**Q: External Storage list call in the Claude Admin API: how do I match my own storage, not a customer's?**

Put an empty entry in the `user_profile_ids[]` filter. On `GET /v1/organizations/external_storage`, the endpoint that lists buckets registered for Enterprise Frontier Safeguards (EFS), an empty entry matches storage that you hold yourself. Entries that carry a user profile ID, such as `uprof_011CZkZCu8hGbp5mYRQgUmz9`, select that customer's buckets instead.

This matters if your code builds the filter from variables: a blank value there matches your own storage, so check your inputs when you mean to look up customers only.